A Claude Pro, Max, or Ultra subscriber holding purchased usage credits (credits for pay-as-you-go use past the plan's limits) gets advance notice of expiry, because Anthropic sends an email before those credits expire. Someone who wants to look up the dates without waiting for that message can find them in Settings, on the Usage page.